"Thinking partner" is the term Anthropic used for Claude in its November 20, 2025 article on new features in the Claude apps. By it, Anthropic meant that Claude "isn't just answering questions but staying with you through the messy process of thinking and building." The company's reasoning was that a person's best work does not happen all at once: it starts as a rough idea and takes shape through conversation, iteration and building.